**The code execution tool on the Anthropic API**

Anthropic introduced the code execution tool in public beta on May 22, 2025, as one of several agent features presented together with Claude Opus 4 and Sonnet 4. The tool lets Claude run Python code in a sandboxed environment to produce computational results and data visualizations. In Anthropic's description, this transforms Claude "from a code-writing assistant into a data analyst" that can iterate on visualizations, clean datasets and derive insights directly within API calls.

The practical difference lies in who runs the code. With the tool, Claude can load a dataset, generate exploratory charts, identify patterns and refine its outputs iteratively based on execution results, all inside a single interaction. Analytical tasks are handled end-to-end, rather than ending with suggested code that the developer must run separately.

Anthropic names five key use cases. Financial modeling covers projections, investment portfolio analysis and complex financial metrics. Scientific computing includes running simulations, processing experimental data and analyzing research datasets. Business intelligence means automated reports, sales data analysis and performance dashboards. Document processing involves extracting and transforming data across formats, generating formatted reports and automating document workflows. Statistical analysis spans regression analysis, hypothesis testing and predictive modeling.

Pricing at the May 22, 2025 announcement had two parts. Organizations received 50 free hours of usage with the code execution tool per day. Beyond that allowance, additional usage cost $0.05 per hour per container.